**Decision guide: should a community skill be surfaced?**

`/related-skills-surfacer`, part of the legal-builder-hub plugin in Anthropic's claude-for-legal repository, mentions community skills that relate to a user's recent task. Its instructions to Claude set several conditions on any suggestion, which can be read as a set of questions.

**What has the user chosen?** The new skill notifications setting in `~/.claude/plugins/config/claude-for-legal/legal-builder-hub/CLAUDE.md` governs the skill. If it reads "None", the skill is off. Under "All", any match is surfaced. Under "Matching practice profile", which is the default, matches are filtered by the user's profile.

**Does the candidate match the task?** Three criteria compare a description of the task with registry skills. There should be keyword overlap between the task and the skill's description. The skill should fit the practice profile, so a transactional lawyer is not offered litigation skills. It should also not be installed already.

**Has it been mentioned before?** The same skill is never to be surfaced twice. The reasoning is that a user who didn't install it the first time saw it and decided no. Dismissals are tracked in `references/surfaced.json`.

**Is the match strong?** Only strong matches are to be surfaced, since weak ones count as noise and surfacing nothing is judged better than annoying the user. If no candidate clears that threshold, the skill produces no output. It does not report "I found nothing."